**We prototyped our Zoom RTMS meeting analysis on free models. A teammate says the Zoom plugin recommends a Gemini model through OpenRouter for production. Is that accurate?**

Your teammate has it right. For production, the Zoom plugin's RTMS AI integration guide in the anthropics/knowledge-work-plugins repository recommends OpenRouter with `google/gemini-2.5-pro`. The guide's stated reason is that this model supports vision and XML tagging.

Vision support matters given what the guide says about the free alternatives: Gemma, Qwen and DeepSeek via OpenRouter have no image support and can't analyze screen shares. The guide also lists context limits and rate limiting as drawbacks of those free models. Its environment variable for the OpenRouter key is `OPENROUTER_API_KEY`, shown as:

```bash
OPENROUTER_API_KEY=sk-or-...
```